**Q: I've got two candidate prompts and no rigorous way of picking between them. What does the Anthropic Console offer for that?**

Use the Anthropic Console's tools for evaluating model responses. They let you evaluate prompts against real-world scenarios using automatic test case generation, and they offer side-by-side output comparison, so two prompts can be viewed next to each other. You can also run test suites and grade response quality. Anthropic describes the purpose as making data-driven decisions about which prompts to deploy, which fits your situation of choosing one candidate over the other.